A paralegal at a publishing house compares two documents produced for the same dispute. The internal version has a bold privilege banner across the top, while the letter addressed to the other side has none. She suspects something was dropped by mistake.

Nothing was. The cease-desist skill in the ip-legal plugin of Anthropic's anthropics/claude-for-legal repository treats the drafted cease-and-desist letter as an external deliverable, since it is sent to the counterparty. For that reason Claude is told not to put this header on the outgoing letter:

```
PRIVILEGED & CONFIDENTIAL — ATTORNEY WORK PRODUCT
```

The documents that stay inside do keep it: the internal draft, the pre-send brief and the triage memo, per the `## Outputs` part of the plugin config.